How a workload selects between the zero data retention (ZDR) workspace and the workspace with 30-day retention depends on the platform. With Claude Models on Google Cloud (Anthropic managed) or Claude Platform on AWS, each request names the workspace it goes through. With the Claude API, a service that sends traffic through both workspaces has to hold a credential for each one, such as a federated token for a service account.